An engineering manager, Rafael, received a research readout whose main advice was to make the first-time experience better. His team cannot turn that into a ticket, and he wants the next readout to give them something to build.

The synthesize-research skill, part of Anthropic's product-management plugin for Cowork and Claude Code, sets the standard he is after: recommendations should be specific enough to act on. It illustrates the difference with a pair of examples. "Improve onboarding" is not actionable. "Add a progress indicator to the setup flow" is. The first names only a broad area, while the second names a particular change and the place where it goes. When Rafael's product manager runs `/synthesize-research` on the interview notes and survey responses, Claude is instructed to write its recommendations at the level of the second example.